# Questions and answers: when a fix in anthropic-sdk-python belongs upstream

Much of the code in the Anthropic Python SDK repository originates somewhere else: in a code generator, in the OpenAPI spec that the generator works from, or in vendored packages. The repository's CLAUDE.md says where each kind of problem gets fixed.

**Retries are broken in generated code. Whose bug is it?**
Broken generated plumbing is a generator bug, and CLAUDE.md names retries, SSE parsing and serialization as examples. Behaviour that the generator owns is fixed upstream.

**The API returned a real response that the generated types can't parse. Is that also the generator's fault?**
CLAUDE.md classes it as a spec bug.

**Where does the model name in `tests/api_resources/` come from?**
It is taken from the spec's `example`.

**Can a problem in `src/anthropic/_vendor/` be patched in place?**
That directory is vendored code, and the instruction is to re-copy it from upstream rather than edit it. Any local changes to a package are listed in its `NOTICE.md`, and whoever re-copies the package carries them over.

**How can a contributor tell a generator commit from a hand-written one?**
The commit trailer shows it. Each commit that the generator produced carries `Stainless-Generated-From: <sha>`, and a hand-written commit does not.

**What does that SHA refer to?**
It identifies the generator's own output for that commit, with no custom code in it. The most recent value is printed by:

```sh
git log -1 --grep='Stainless-Generated-From' --format='%(trailers:key=Stainless-Generated-From,valueonly)'
```